A project manager at a regional bank had a rewritten module ready, but the original program could not be started on the machine where the check would run. She hoped the top verdict was still within reach.

It is not. The `/code-modernization:modernize-verify` command in the Code Modernization plugin gives each module one of three verdicts: PROVEN, PARTLY PROVEN or NOT PROVEN. If the legacy cannot run in the environment, Claude is told to say so plainly. The proof is then trace-based, and the verdict cannot be PROVEN.

The limit is also recorded in `analysis/$system/equivalence/test-runs.json`, whose `legacy` object has this shape:

```json
"legacy": { "ran": true, "how": "one line: how the legacy runs here", "why": "" }
```

When the legacy cannot run, `ran` is `false` and `why` holds the reason.